Accepting a form's suggested value seemed harmless to the engineer behind a pet-insurance quoting bot. He created an identity rule in the Claude Console, left the Helm defaults alone, and now the cluster can't authenticate.

The cause is an audience mismatch in MCP tunnels on Claude Platform (research preview). The Anthropic Helm chart defaults its Workload Identity Federation audience to `api.anthropic.com`, without a scheme. The Console's federation-rule form suggests `https://api.anthropic.com`. Authentication fails unless the two strings match byte-for-byte.

Changing either side resolves it. He can set the rule's audience to `api.anthropic.com`, which agrees with the chart's default. He can instead keep the rule as it is and override the chart in `values.yaml`:

```yaml
api:
  wif:
    audience: "https://api.anthropic.com"
```

Only one of the two changes is needed, and both sides must end up with the identical string.